Two brothers maintain an open-source mapping library. They want both of them involved in every change, whatever file it touches, but they fear that a "two approvers" rule would need a third person, since one of them always wrote the code.

A single rule in the Claude Approvals policy file, `.claude/approvals.yml`, fits:

```yaml
version: 1
rules:
  - purpose: "A change takes two people."
    paths: ["**"]
    verdict: { claude: comments, seats: 2 }
```

The pattern `"**"` under `paths` matches every file. The `verdict` says what Claude does and who has to approve. Here `seats: 2` means that two people have to approve, and the author can count as one of them, so the other brother completes the pair. `claude: comments` means that Claude comments on the pull request.